In last week's forecast meeting, a sales director named Helen showed an at-risk list that disagreed with the finance lead's numbers. One renewal date was off by a month and two accounts had the wrong owner, because her list came from an old personal spreadsheet.

The fix is to run her renewal risk audit in Claude Cowork with the Salesforce connector. It pulls the renewal book (the accounts coming up for renewal), ARR (annual recurring revenue), owner, and any logged exec commitments straight from the CRM. When renewal date, ARR, and owner come from Salesforce as the authoritative source, the audit and the forecast agree.

Helen opens Customize → Connectors in Cowork, connects Salesforce, and then asks Cowork to score each account renewing in the next 90 days red, yellow, or green.